Finance at a language-learning company flags something odd: curriculum-writing agents capped at $10 keep pausing, yet the billed spend for those jobs comes in under $10. The developer suspects that the cap fires early. The company has negotiated discounts.

Nothing is misfiring. A session budget in Claude Managed Agents (beta) is compared against the session's list cost, which is everything the session consumes priced at public list rates. List cost is not the contracted price. When an organization has negotiated discounts, the session still reaches its cap when the list-price total does, so billed spend might be lower than the cap.

The practical step is to think of `max_list_cost` in list-price terms when choosing a number. A value of `"1000"` (whole US cents, so $10) allows $10 of list-priced tokens, web searches and running time, whatever the organization's discount is.